**Q: Checking my understanding of Gusto's `update_payroll`: if someone has 40 hours and I want to add 5, I send 45, not 5?**

Correct. According to the connector notes in Anthropic's small-business plugin, values in `update_payroll` replace the current value:

```
hours: "45"
```

That sets the line to 45; it does not add 45. For this reason the plugin tells Claude to always call `get_payroll` first, compute the total from the current value, and show the change, such as "40 → 45", before making the call. The update is partial, so employees and lines you omit are left alone. `update_payroll` also cannot submit a payroll. Submitting is the job of `run_payroll`, which the small-business plugin never calls.